**`client.beta.sessions.delete` and `client.beta.sessions.archive`** are two distinct beta methods of the Anthropic TypeScript SDK. `delete` calls DELETE /v1/sessions/{session_id} and returns `BetaManagedAgentsDeletedSession`. `archive` calls POST /v1/sessions/{session_id}/archive and returns a `BetaManagedAgentsSession`. Each is called with the session ID first and a parameters object, written `{ ...params }`, second.

```ts
client.beta.sessions.delete(sessionID, { ...params })  // -> BetaManagedAgentsDeletedSession
client.beta.sessions.archive(sessionID, { ...params }) // -> BetaManagedAgentsSession
```